**We wrote our own code to fetch skills into a self-hosted Claude Managed Agents sandbox, and the scripts inside them won't execute. What did we miss?**

File permissions, most likely. The `ant` CLI and the SDK mark downloaded skill files executable automatically, but a hand-written download has to set those permissions itself.

You may be able to delete your code instead. When the SDK's `AgentToolContext` is given both `client` and `session_id`, it downloads the skills attached to the agent into `{workdir}/skills/<name>/` before tool calls begin. With a working directory of `/workspace`, a skill named `reports` lands in `/workspace/skills/reports/`. Anthropic stores the skills, and they are copied into your sandbox for the session.